**Giving developers the whole million tokens**

Developers at a robotics startup complain to Farid, their device administrator, that Code sessions in Claude Desktop summarize near 400K tokens on `bedrock/us.anthropic.claude-opus-5`. They want the full 1M context window for their monorepo work through the company's LLM gateway.

The 400K figure is the default auto-compact window for model IDs that contain the name of a current natively 1M model, on Claude Desktop 18.19841.1 and later. To let Code sessions use the full 1M tokens, Farid adds a `modelSettings` entry to Claude Code managed settings, one for each model version, on each device. The entry's format appears under "Compaction near 400K on a 1M model".

He should not improvise this change. New managed settings can replace Claude Desktop's policy, including the sandbox, so he must follow the procedure "Add a key to Claude Code managed settings".